# Editing a slide that overstates programmatic tool calling

**Draft slide.** "Programmatic tool calling cuts Claude API tokens tenfold for any agent."

**Editor's notes.** The feature lets Claude call tools from a script in the code execution container (tool version `code_execution_20260120` or later). The draft takes one illustration and presents it as a universal result.

*The tenfold figure is a rough example.* It describes one case: 10 tools called directly use about 10 times the tokens of the same calls made programmatically with a summary returned.

*Measured savings are smaller.* Across production API traffic, requests whose `tools` array holds 10 to 49 definitions typically save 20 to 40 percent. On a project-management agent benchmark with 75 tools, Anthropic's internal evaluation of a production Claude model showed billed input tokens falling by roughly 38 percent while task accuracy stayed the same.

*"Any agent" is false.* The same internal evaluations included τ²-bench, covering airline, retail and telecom domains with one or two sequential tool calls per turn. There the feature cost roughly 8 percent more and left scores unchanged. Strictly sequential workflows are a weak fit: if Claude must reason over one result to choose the next call, the script has no way to remove that model round trip.

**Revised slide.**

- Typical token savings: 20 to 40 percent for requests with 10 to 49 tool definitions.
- Internal 75-tool benchmark: roughly 38 percent fewer billed input tokens, same accuracy.
- Sequential τ²-bench tasks: roughly 8 percent more cost, same scores.
- Actual savings vary with the shape of the workload.